**Revoke the tunnel's tokens: the Owner's step**

Revoke the tunnel's tokens is the Owner step that follows archiving in a Claude Enterprise MCP tunnel compromise. It runs like this:

1. On the **Tunnels** page, set **Status** to **All**.
2. Open the archived tunnel.
3. Revoke each token under **Setup tokens** and each token under **Connect tokens**.
4. Tell the engineer who runs the stack if any revoke fails.

The step doesn't apply to a tunnel whose banner said "This is a beta tunnel."